# Troubleshooting `tool_choice={"type": "any"}` in the Claude API

The `any` setting makes a tool call compulsory and lets Claude decide which of the supplied tools to use. The snippets below use the Anthropic Python SDK's `client.messages.create`.

**The request fails with a 400 error.**
Check the model. Claude Opus 5.5, Claude Sonnet 5.5, and Claude Fable 5.1 reject forced `tool_choice`, meaning `{"type": "any"}` or `{"type": "tool"}`. Claude Haiku 5.5 (`claude-haiku-5-5`) accepts it. To stay on one of the three rejecting models, use one of these routes:

- Set `tool_choice={"type": "auto"}` and give an explicit instruction that names the tool.
- Add `"strict": true` to the tool definition.
- Use structured outputs (`output_config.format`).

**Claude replies in plain text, and the user never sees it.**
The default is `auto`, under which Claude decides whether to call a tool at all. That is a poor match for an application whose only route to the user is a tool, for example an SMS chatbot that delivers every message through `send_text_to_user`. On Claude Haiku 5.5, an application that should never produce a non-tool response can switch to:

```python
tool_choice={"type": "any"}
```

**A tool is called even for chit-chat or nonsense.**
This is the intended effect of `any`. In the Claude Cookbook "Tool choice" notebook (published May 15, 2024), Claude Haiku 5.5 received "Hey there! How are you?" and answered by calling `send_text_to_user`. A string of random letters was handled the same way, with a text that asked what help the user wanted. If some messages should be answered with no tool, use `auto`.